Priya runs operations for a small furniture shop. A Claude agent set up to compile order reports was paused during a warehouse move, and she has been building the reports by hand since. Her developer wonders whether the whole setup has to be rebuilt.

The setup is a Managed Agents deployment: a configured instance of an agent, bound to its environment, credentials, initial events and optional schedule. The Claude API has a beta endpoint for lifting the pause, Unpause Deployment. It is a POST to `/v1/deployments/{deployment_id}/unpause`, where the path names the existing deployment.

```bash
curl https://api.anthropic.com/v1/deployments/$DEPLOYMENT_ID/unpause \
    -X POST \
    -H 'Content-Length: 0' \
    -H 'anthropic-version: 2026-10-21' \
    -H 'anthropic-beta: managed-agents-2026-04-01' \
    -H "Authorization: Bearer $ANTHROPIC_API_KEY"
```

The call returns the deployment object, which in Anthropic's example response has `"status": "active"`.